Half of a mobile team works in VS Code, and the backend group uses JetBrains IDEs. When their lead mentions adopting Claude Code, Anthropic's AI coding agent, one backend developer objects that he doesn't want to keep flipping between his editor and a separate window all day.

He doesn't have to. Claude Code is available inside editors in two forms: an extension for VS Code and a plugin for JetBrains. Both offer the same Claude Code features, embedded in the editor, so neither group gives anything up by staying in the tool it already uses.

The lead can point the VS Code users to code.claude.com/docs/en/vs-code and the JetBrains users to code.claude.com/docs/en/jetbrains for their respective integration.